**`"outputStyle": "Explanatory"`**

Setting `outputStyle` to `"Explanatory"` in a Claude Code `settings.json` selects the built-in Explanatory output style. An output style is a saved set of instructions that changes Claude's role, tone, and output format. Explanatory in particular adds educational insights between tasks. The complete setting looks like this:

```json
{
  "outputStyle": "Explanatory"
}
```